In a Kubernetes install of Claude Managed Agents self-hosted sandboxes, only the dispatcher pod mounts the environment's credentials; sandbox pods do not mount them. `ANTHROPIC_ENVIRONMENT_KEY`, `ANTHROPIC_ENVIRONMENT_ID` and `ANTHROPIC_BASE_URL` all sit in a single generic Secret in the `cma` namespace, named `cma-environment`:

```sh
kubectl -n cma create secret generic cma-environment \
  --from-literal=ANTHROPIC_ENVIRONMENT_KEY="$KEY" \
  --from-literal=ANTHROPIC_ENVIRONMENT_ID="$ENV_ID" \
  --from-literal=ANTHROPIC_BASE_URL="https://api.anthropic.com"
```

Swap the last value for a custom base URL if you use one.